A school's timetable service runs on the JVM, and its developer was about to hand-write signed HTTP calls to AWS just to turn schedule changes into friendly notices. The Java SDK handles Claude in Amazon Bedrock (`bedrock-mantle`) by plugging a backend into the regular client. `BedrockMantleBackend` lives in `com.anthropic.bedrock.backends`, and `fromEnv()` finds the region through the default AWS Region provider chain.

```java
AnthropicClient client = AnthropicOkHttpClient.builder()
    .backend(BedrockMantleBackend.fromEnv())
    .build();

Message message = client.messages().create(
    MessageCreateParams.builder()
        .model("anthropic.claude-sonnet-5")
        .maxTokens(1024)
        .addUserMessage("Announce that chemistry moves to room 12.")
        .build()
);

message.content().stream()
    .filter(ContentBlock::isText)
    .findFirst()
    .ifPresent(block -> IO.println(block.asText().text()));
```

The reply is a list of content blocks, so the stream keeps the first text block and `block.asText().text()` reads its string.